`secrets.json`, the file secret store of MCP Inspector v2, is plaintext with mode `0600` when no key is supplied. That mode keeps out other non-root users for as long as it holds, and nothing else. Root can read the file, and so can members of the `docker` group on a container host. Anyone with a copy (a backup, snapshot, synced home directory or commit) has the secrets, as does any program running as your user, including the stdio servers the Inspector starts.